**`metadata` spelling by SDK language**

`metadata` is the name of the Claude Managed Agents (beta) session field that holds file references for a self-hosted sandbox, such as an S3 path or a commit SHA. Two SDKs spell it with a capital letter: C# and Go use `Metadata`. The spelling applies both when references are passed in and when a retrieved session is read to stage its files. Python uses the lowercase form:

```python
session = client.beta.sessions.create(
    agent=agent.id,
    environment_id=environment.id,
    metadata={"input_file": "s3://my-bucket/data.csv"},
)
```